**How to prepare for a CA replacement on an MCP tunnel in Claude Enterprise**

The certificate authority (CA) of an MCP tunnel signs the server certificate that your proxy presents. When the setup component of the tunnel stack (the software you deploy for the tunnel) created it, the CA lasts 5 years, and you are responsible for replacing it. These checks come before that work.

1. **Count the CAs on the tunnel.** The maximum is 2. Every CA certificate that hasn't been revoked counts, and expired ones are included. With both slots taken, claude.ai shows "Limit of 2 certificates reached", or setup fails at the limit. Revoking an unused CA removes it from the count.

2. **Ask for a new setup token.** Replacement needs one. Someone with the Owner or Primary Owner role creates it in claude.ai and selects its lifetime. Have it created for the tunnel you're working on, because each token works for one tunnel.

3. **Check token headroom.** A tunnel allows 20 setup tokens, alongside 20 connect tokens. Expiry doesn't free a place in either group. Only revoking a token does.

4. **Review any code of your own.** The setup component adds its CA through Anthropic's tunnel certificate API, which is in beta. If your code calls that API with a setup token, it must send this header:

```
anthropic-beta: mcp-tunnels-2026-06-22
```

5. **Arrange cleanup.** After setup, have an Owner revoke the setup token, which also returns its place among the 20.